Intuit QuickBooks in Claude splits support between two companies. Intuit handles the Intuit sign-in, the QuickBooks subscription, and data in QuickBooks, through QuickBooks support at https://quickbooks.intuit.com/learn-support/en-us. Claude support handles the Claude account, the Claude plan, and installing the plugin. If numbers look wrong, the user should compare them with what QuickBooks shows and contact Intuit if the data is wrong there too.